**Strange one: I exported the machine name through OTEL_RESOURCE_ATTRIBUTES in `/etc/profile`. It shows up when I log in and run `claude`, but never for Claude Desktop SSH sessions. I tried setting it on my laptop too. What gives?**

Neither location reaches a Desktop SSH session. `/etc/profile`, like any file that only login shells read, applies when you run `claude` from a login shell, but Desktop doesn't launch Claude Code through a login shell. A value set on the computer that runs Desktop fails for a different reason: Desktop doesn't pass it along to the SSH session.

Set the variable under `env` in the managed settings file on the remote machine, in the block that turns telemetry on, for example `"OTEL_RESOURCE_ATTRIBUTES": "host.name=build-7"`.